An operations lead edited the policy file to allow a new host, messaged an existing session, and found the host still blocked. A colleague changed a rule from the command line, and it worked within seconds.

The two methods reach different sandboxes in the NVIDIA OpenShell quickstart for Claude Managed Agents (anthropics/claude-quickstarts).

An edit to any part of `policy.yaml` reaches new sandboxes only, which means new sessions. The script `on-work.sh` reads the file when it creates a sandbox, so her existing session kept its old policy. She needs to create a new session to see the edit.

The command `openshell policy update` changes network rules only and reaches just the one sandbox it names. A running sandbox picks up the change within about ten seconds, and a stopped one picks it up at its next start. The change survives stop and start, so her colleague's rule stays until someone removes it.